**Q: What actually happens when a customer gives Qonto's operator agent a pile of pay slips or a client list?**

The operator agent, which handles high-frequency admin work in the Qonto app, routes each request to a specialized agent scoped to that task, and that agent handles it end to end. For payroll, Anthropic's case study on Qonto describes a customer dragging 15 or 20 pay slips into Qonto. The agent prepares them all in what Qonto calls a "bulk transfer", ready for one final review before everything sends. Invoicing follows the same flow: the customer drops in a CSV of clients and the operator agent drafts every invoice.